A product manager heard in standup that the latest automated tests went badly on the payments branch. He would like a summary, but nobody gave him a number for that run and he does not know where to find one.

He does not need one to start. The testdino-runs skill, in the TestDino plugin hosted in anthropics/claude-plugins-community, tells Claude to use `list_testruns` first when the user does not already know the exact run ID or counter. In the skill's preferred flow, `list_testruns` is the tool for finding the relevant run, and `get_run_details` follows for one specific run.

So he asks Claude to show failed runs on the payments branch, a request the skill lists as a good fit. Branch and status are among the common filters the skill names. If the `projectId` is also unknown, the flow calls `health` before listing runs.